Kwame looks after several Claude Platform tunnels for a logistics company. He tracks what has been added to each one in a spreadsheet that has drifted out of date. He wants a TypeScript script that adds an entry to a tunnel and then asks the API what that tunnel holds.

The entries are tunnel certificates, which the Anthropic TypeScript SDK handles in beta under `client.beta.tunnels.certificates`. To add one, he calls `create(tunnelID, { ...params })`, which sends POST /v1/tunnels/{tunnel_id}/certificates and returns a `BetaTunnelCertificate`. To see a tunnel's certificates, he calls `list(tunnelID, { ...params })`, which sends GET to that same path and returns a `BetaTunnelCertificatesPageCursor`. For these two methods the leading argument is the tunnel's ID.

```ts
// client: the SDK client; params: each call's request parameters
const cert = await client.beta.tunnels.certificates.create(tunnelID, { ...params });
const certs = await client.beta.tunnels.certificates.list(tunnelID, { ...params });
```